A nightly job that handles fifty tasks with the Claude Agent SDK builds its configuration for each of the fifty runs, as `ClaudeAgentOptions(...)` in Python or `options` in TypeScript. After a move to Claude Managed Agents (beta), the same job creates a session per task but performs its setup a single time. That setup is two Python calls, `client.beta.agents.create(...)` for the agent and `client.beta.environments.create(...)` for the environment, whose results all fifty sessions share.

```python
agent = client.beta.agents.create(
    name="Task Runner",
    model="claude-opus-5-6",
    tools=[{"type": "agent_toolset_20260401"}],
)
environment = client.beta.environments.create(
    name="weather-env",
    config={
        "type": "cloud",
        "networking": {"type": "limited", "allow_package_managers": True},
    },
)
```